**Q: Credentials needed for Zoom Meeting SDK on macOS?**

The Zoom plugin's Meeting SDK macOS 5-Minute Preflight Runbook, in the anthropics/knowledge-work-plugins repository, lists three groups to confirm. First come the Meeting SDK app credentials, which are the Client ID and Client Secret. Second is a Meeting SDK signature/JWT, and the runbook specifies that it is generated by your backend. Third are the meeting identifiers: the `meetingNumber` and the password. One more credential, called a ZAK, is listed for host start flows when needed, so it concerns starting a meeting as the host. Confirming these is the second step of the runbook, after confirming the integration surface and before checking the lifecycle order.